Hana leads a small mobile team and has a habit of watching a long refactor until it finishes, only so she can type the next instruction at the right moment. The waiting eats her afternoons.

For a Claude Code cloud session, a session running on cloud infrastructure, she can post the next instruction early from the `claude` CLI:

```bash
claude -p "When the refactor is done, update the changelog" --cloud <session-id>
```

The message is queued and the command exits without waiting for an answer. That behavior suits three jobs: redirecting a session that has been running a long time, lining up the following step while the present one is still wrapping up, and sending follow-ups from a CI script. Hana must be logged in with `claude auth login` on the machine that runs the command.